**Estimating the work to port our Claude API client to Claude Platform on AWS. What's the actual diff?**

Three things change: the base URL, the authentication method, and one header. The base URL becomes `aws-external-anthropic.{region}.api.aws`. Authentication moves to AWS credentials or an API key generated in the AWS Console. Inference and resource requests also carry the `anthropic-workspace-id` header.

Your payload-building and response-parsing code can stay. Claude Platform on AWS serves the Claude API at `/v1/{endpoint}`, and request and response shapes are the same as on the first-party Claude API. One caveat belongs in the estimate: some platform features differ on Claude Platform on AWS, so confirm that the features your integration depends on are supported before you finalize the plan.